# Sending feedback from Claude Code inside VS Code

Kenji builds mobile apps and runs Claude Code only through the VS Code extension. A coworker who works in a terminal told him how to report a problem: pick how much session history to include, then approve a consent screen. When Kenji follows along in his editor, a different dialog appears, and he wonders whether he did something wrong.

He didn't. In the Claude Code VS Code extension, the `/bug` command opens the extension's own feedback dialog instead of the usual report flow. This behavior requires Claude Code v2.1.229 or later.

Kenji types the command at the start of a message:

```
/bug
```

He then gives his feedback in the dialog that the extension shows. His coworker's description matches the way `/bug` works outside the extension, where the session-history choice and the consent screen come before anything is sent.